**Q: If I have Claude grade answers and return its verdict in XML tags, can I count on an XML parser reading it every time?**

No, parsing can fail. The recorded end-to-end evaluation in the Claude Cookbook RAG guide (July 2, 2024), which used Claude 3.5 Sonnet as the judge, hit this on one question and logged:

```
ERROR:root:XML parsing error: mismatched tag: line 3, column 601
```

The error appeared as the run reached question 70 of 100. It didn't stop the evaluation, which carried on with question 71 and the remaining questions. Build your own grading loop with the same tolerance: log a verdict that won't parse and move to the next question.